"Successfully replaced text" should come back only after the old text was found a single time and the file was rewritten. A Python handler for the text editor tool in the Claude API (`str_replace_based_edit_tool`) can guarantee that by counting first: none found yields "Error: No match found", and two or more yields a message stating how many. The example helper built on this logic is `safe_replace(file_path, old_text, new_text)`.

```python
def safe_replace(file_path, old_text, new_text):
    with open(file_path, "r", encoding="utf-8") as f:
        content = f.read()

    count = content.count(old_text)
    if count == 0:
        return "Error: No match found"
    elif count > 1:
        return f"Error: Found {count} matches"
    else:
        new_content = content.replace(old_text, new_text)
        with open(file_path, "w", encoding="utf-8", errors="replace") as f:
            f.write(new_content)
        return "Successfully replaced text"
```